How far an organization's members have progressed in Claude Academy courses can be read through the Claude API. Progress is reported in records called Academy Enrollments, each tied to a member and to one course. The request that lists them for the organization's members is `GET /v1/organizations/academy/enrollments`, named List Academy Enrollments in the beta Organization reference.